To learn whether a PDF already has a designated place for a signature, Claude looks through the `formFields` returned when the document is opened in Anthropic's PDF Viewer plugin. Any signature-type field there comes with its page and bounding-box coordinates. The document is opened by calling the `display_pdf` tool, unless an existing `viewUUID` for an open viewer can be reused. This check is the second step in the workflow of the plugin's `/pdf-viewer:sign` command.